**Hi! I'm trying out Apify with Claude and wondering: is there anything in the plugin for reading Apify's documentation, or for flagging something that's gone wrong?**

Both are covered in the tool list of the Apify plugin for Claude. For documentation there are two tools, `search-apify-docs` and `fetch-apify-docs`, one named for searching Apify's docs and the other for fetching them. For flagging trouble, the Apify plugin has a tool called `report-problem`. The documentation search is distinct from `search-actors`, which is for finding Actors, Apify's name for its web scraping and automation tools.